**Tracing a thread back to the run that made it**

An automation developer at a property management firm has thread records from many sources mixed together. To group the ones produced by the same workflow run, he has been matching agent names and timestamps, and the matching breaks whenever two runs overlap.

The thread object in the Claude API's beta Managed Agents endpoints stores the link itself. On a session thread, which is an execution thread within a session, `workflow_run_id` is the identifier of the workflow run that created the thread. For any other thread the value is `null`:

```json
{
  "id": "sthr_011CZkZVWa6oJjw1rgXZpnBt",
  "type": "session_thread",
  "workflow_run_id": null
}
```

He can group records by `workflow_run_id` and place the `null` ones in a separate bucket for threads that no workflow run created. The field appears in the `BetaManagedAgentsSessionThread` object that Archive Session Thread returns.